**Support reply: "My workflow run ended, but the agent never wrote its summary"**

*Product: Claude Managed Agents (beta), session with dynamic workflows and a budget.*

Thanks for the event log. It shows a `session.status_idle` with `budget_reached`, and after it the run's `workflow_run.status_ended`. That order explains the silence.

When a workflow run ends, the server passes the agent an ending notice and the agent takes a turn on it. Your run ended while the session was paused at its budget, and in that case the turn waits until you raise or remove the budget. If you raise it, remember that the amount is in cents: "500" is $5.

Your client is the basic run-following loop, which exits at an `end_turn` idle with no run open or when the session terminates, and waits at all other idles. Reacting to `budget_reached` is left to your code, and the same goes for `retries_exhausted`. Neither of these, nor `requires_action`, tells you whether the agent has read a notice, so please don't use them as a completion signal.

The log also has an interrupt that you sent to unstick the session. An idle caused by your own request is judged differently. Since a run had ended after the last idle that counted, you need a later one, and after an interrupt that means an idle following your next `user.message` or `user.define_outcome`. Had no run ended in that window, the idle could be treated like any other.

We suggest lifting the budget, sending a `user.message`, and then waiting for `end_turn` with no run open.